**Before and after: repairing a ticket-labeling request on Claude Haiku 4.5**

A team labels support tickets with `claude-haiku-4-5-20251001` through the Claude API. They turned on extended thinking, which sets a fixed thinking budget with `budget_tokens`, and they do not use interleaved thinking. The first draft had four faults.

| Setting | Before | After |
|---|---|---|
| `budget_tokens` | 800 | 1,024 |
| `max_tokens` | 1,024 | 3,000 |
| `tool_choice` | `any` | `auto` |
| End of the request | a prefill | the user's message |

**Budget.** 800 is below the minimum, so the API answers with a 400: `thinking.enabled.budget_tokens: Input should be greater than or equal to 1024`. The team wanted the smallest legal budget, and exactly 1,024 qualifies.

**`max_tokens`.** Raising the budget created a second conflict, because it now equaled `max_tokens`. When interleaving isn't in effect, `max_tokens` has to exceed `thinking.budget_tokens`, or the request gets a 400 `invalid_request_error`. The usual choices are a lower budget or a higher `max_tokens`. With the budget already at its minimum, only the second was open.

**`tool_choice`.** The value `any` forces tool use, as does naming a specific tool. Either one triggers the 400 `Thinking may not be enabled when tool_choice forces tool use.` The values `auto` and `none` avoid it, and the team chose `auto`.

**Prefill.** The draft ended with a few words of the assistant's reply written in advance. This fault returns no error. The assistant turn in progress no longer starts with a thinking block, so the API serves the request with thinking off. Removing the prefill removed that cause.